When someone asks Claude for a spreadsheet, a presentation, a Word document, or a PDF, the file creation is powered by Skills running behind the scenes. The person doesn't have to trigger anything, because Claude brings in the relevant one on its own. These built-in capabilities for Excel, PowerPoint, Word, and PDF files are known as Anthropic Skills. Unlike custom Skills, which users or organizations write, they are made, tested, and kept up by Anthropic.